**Limits on auto mode allow rules**

Auto mode allow rules, the plain sentences that pre-approve actions in Claude Tag's Slack sessions, have two size limits. A scope holds up to 50 rules, where a scope is a channel, a workspace or the organization-wide **Slack** page. Each individual rule can be up to 1,024 characters long.